**Q: If I flip the focus view from the Claude app during a Remote Control session, will that overwrite the preference I saved in Claude Code?**

Your saved selection stays unchanged. From Claude Code v2.1.281, `/focus` works from mobile and web over Remote Control, the feature that lets another device drive a session running on your machine. It has two forms:

```text
/focus on
/focus
```

Passing `on` or `off` as an argument sets the focus view explicitly, and running the command with no argument toggles it. Whichever form you send from your phone or browser, it applies to the current session only.